Three attempts is the retry ceiling that the plugin-dev mcp-integration tool-usage reference sets for a failing Model Context Protocol (MCP) call in a Claude Code plugin. It applies to errors such as rate limits or network failures, with a wait before retrying. Once retries are exhausted, the user is told and a configuration check is suggested; a successful call moves on to processing the data. These steps make up the reference's error handling pattern.

```markdown
Steps:
1. Try to call mcp__plugin_api_server__get_data
2. If error (rate limit, network, etc.):
   - Wait and retry (max 3 attempts)
   - If still failing, inform user
   - Suggest checking configuration
3. On success, process data
```